`no_violation` is the `determination` value that tells Anthropic a Safety Case, taken as a whole, involved no violation. It is sent in the respond request of the Safety Cases API, which is in beta. With this value, `policy_categories` can be dropped from the request or passed as an empty list. Like any response, it closes the case and is permanent. In Python, with a Console Admin API key on Claude Platform:

```python
client = anthropic.Anthropic(api_key=os.environ["ANTHROPIC_ADMIN_KEY"])

case = client.beta.compliance.review.cases.respond(
    "rvc_01Hq3Zt8KpWv5NcR2yLbXs7D",
    determination="no_violation",
)
```